A practice question can have one rule under the Uniform Bar Exam (UBE) or majority approach and a different rule in the student's own jurisdiction. Anthropic's law-student plugin, from the claude-for-legal repository, instructs Claude to spell out such a divergence in its answer. Every response from the student, correct or not, also gets an explanation of why, and misses are tracked for patterns. These feedback instructions are part of the plugin's `bar-prep-questions` skill.